A script that a game studio's tools programmer wrote reports exactly 100 Claude projects every night, although the studio has several hundred.

It is reading only the first page of the Claude API's beta Get Chat Project Usage endpoint (Claude Enterprise plan, `read:analytics` scope). The `limit` parameter sets results per page from 1 to 1000 and defaults to 100. Each response has a `next_page` field holding an opaque cursor; the script passes it unchanged as `page` on the next request and stops when `next_page` is null, which means there are no more results. Raising `limit` cuts the number of calls, but the loop is still needed.

```bash
curl -G https://api.anthropic.com/v1/organizations/analytics/apps/chat/projects \
    -d 'date=2026-04-20' -d 'limit=1000' \
    --data-urlencode "page=$NEXT_PAGE" \
    -H 'anthropic-version: 2026-10-21' \
    -H "Authorization: Bearer $ANTHROPIC_API_KEY"
```